An appliance-manual helper offers a "quote this answer" button. Pressing it copies part of Claude's earlier reply, source references included, into the customer's next turn. The app also seeds each chat by placing the manual in Claude's opening turn. On Claude API version `2026-10-21`, these conversations fail with HTTP 400.

Both habits break validation rules of that version. A `document` block placed directly in an `assistant` message returns a 400 error. A `text` block with non-empty `citations` in a `user` message returns a 400 error too. The developer should take the manual's `document` block out of the `assistant` message, and should remove the `citations` from any quoted `text` block before adding it to a `user` message. Each rule triggers the error independently, so fixing only one leaves the request failing with `invalid_request_error`, which is not retryable.